On Monday, a developer of a warehouse inventory assistant logged in with admin rights for one chore. By Wednesday she notices that her routine Claude API commands are still running under that admin login.

The `ant` CLI behaves this way by rule: an `ant auth login` that names a profile (a stored login) also makes it the active one. She can bracket the privileged login with two commands (`--admin` needs `ant` 1.39.0 or later):

```sh
ant profile list
ant auth login --profile admin --admin --base-url https://api.anthropic.com
ant profile activate <profile>
```

The list marks the active profile with `*`, and that name goes into `ant profile activate` afterwards. When nothing was marked, or when the marked entry was the privileged profile itself, she activates some other profile from the same list.